**The Zoom OAuth token response**

The response from Zoom's token endpoint, `https://zoom.us/oauth/token`, is a JSON object with five fields. The Zoom plugin's Zoom Apps SDK OAuth reference shows it this way:

```json
{
  "access_token": "...",
  "token_type": "bearer",
  "refresh_token": "...",
  "expires_in": 3600,
  "scope": "zoomapp:inmeeting"
}
```

A Zoom App gets an `access_token` and a `refresh_token`. The `token_type` is "bearer", `expires_in` is 3600 seconds, and `scope` reports the scope, which in this example is `zoomapp:inmeeting`.